**Plugins in Claude Duet: yes or no? I run a small shop and wouldn't know which to pick.**

Yes, Claude Duet supports plugins, and the small business plugin is one example. You don't have to know the options ahead of time, since Claude Duet can suggest plugins that fit your work. To use it, you need an invitation from the waitlist or from a Claude Duet user, a Pro, Max, or Ultra plan, and a Claude account in the US, India, Indonesia, Brazil, or Japan. Claude Duet is a research preview, so its features can change.